Interrupting the agent ends open scripts in a Claude Managed Agents session with async tools (beta, header `managed-agents-2026-04-01`). Two error situations call for it. The first is a session that stays `running` after a `session.error` event, where the interrupt ends the scripts that are still open. The second is a refusal of async tools by the Messages API, for the thread's model or for your organization, where the interrupt comes before you create a new session.